`tool_use.name`, `tool_use.input` and `tool_use.id` are the attributes that the Anthropic Python SDK exposes on a `tool_use` block taken from `response.content`. They hold the tool's name, its arguments and the call's identifier. In a Claude Messages API example with `claude-opus-5-6` and the question "What's the weather in San Francisco?", printing the first two showed this call:

```python
tool_use = next(block for block in response.content if block.type == "tool_use")
print(f"Claude called {tool_use.name} with {json.dumps(tool_use.input)}")
```

```text
Claude called get_weather with {"location": "San Francisco, CA"}
```